**Q: Short version, please: how does my app learn that someone's Sign in with Claude link is gone?**

It learns from a failed token refresh. In Sign in with Claude, which is in beta, a sign-in connection is the lasting link between your app and a user's Claude account, and it is created when the user approves offline access. Anthropic sends your app no notification when that connection ends. The sign to watch for is the `invalid_grant` error on a refresh. Once you see it, treat the user as signed out and send them to sign in again with offline access. If your app keeps tokens on each device, let the user start that sign-in, because it ends their tokens on other devices.